**Q: The regulatory-legal config is just a text file I can edit by hand, yes? And how do I redo setup if I'd prefer that?**

Yes. The regulatory-legal plugin from Anthropic's claude-for-legal repository keeps its configuration in a plain-text file that you can read and edit directly: `~/.claude/plugins/config/claude-for-legal/regulatory-legal/CLAUDE.md`. Three forms of the interview command cover the alternatives:

```
/regulatory-legal:cold-start-interview --redo
/regulatory-legal:cold-start-interview --redo <section>
/regulatory-legal:cold-start-interview --check-integrations
```

The first runs a full re-interview, the second re-interviews a single part, and the third re-checks what is connected. Editing the file is the route suggested for a quick change.